**Design note: a provisioning pipeline on Claude Platform on AWS**

The pipeline creates and retires environments, vaults and webhooks on Claude Platform on AWS. Its IAM role needs actions from the `aws-external-anthropic` namespace, and its calls appear in CloudTrail under two event types.

Environments and vaults share a shape, with six top-level routes each:

| Operation | Under `/v1/environments` | Under `/v1/vaults` |
| --- | --- | --- |
| `POST` on the collection | `CreateEnvironment` | `CreateVault` |
| `GET` on the collection | `ListEnvironments` | `ListVaults` |
| `GET /{id}` | `GetEnvironment` | `GetVault` |
| `POST /{id}` | `UpdateEnvironment` | `UpdateVault` |
| `POST /{id}/archive` | `ArchiveEnvironment` | `ArchiveVault` |
| `DELETE /{id}` | `DeleteEnvironment` | `DeleteVault` |

Archiving and deleting are distinct actions, so the role can be allowed to archive an environment or vault without being allowed to delete it.

Webhooks have their own set. `POST /v1/webhooks` takes `CreateWebhook` and `GET /v1/webhooks` takes `ListWebhooks`. On `/v1/webhooks/{id}`, `GET` takes `GetWebhook`, `POST` takes `UpdateWebhook` and `DELETE` takes `DeleteWebhook`. Regenerating a signing secret through `POST /v1/webhooks/{id}/regenerate_signing_secret` has a dedicated action, `RotateWebhookSecret`. This design withholds it, because the pipeline only creates and edits webhooks.

Logging splits the pipeline's activity in two. Vault calls, credential routes among them, and webhook calls are CloudTrail Management events. Environment calls, including those to the work routes, are Data events, as are session and memory store calls. Reconstructing a full pipeline run requires both event types.